Application controls and automated processes need support from controls over the surrounding IT environment in order to function reliably. Those supporting controls fall into three groups, namely access controls, change management and IT operations. Anthropic's audit-support skill, the SOX 404 skill in its finance plugin, lists them among its common control types under the name IT general controls, abbreviated ITGCs.